**Turning on the Zoom SDK's Windows-specific methods in a project**

So that the Zoom Windows SDK's `#if defined(WIN32)` blocks are included, a project has to define `WIN32`, and the way to do so depends on the build system. With CMake, it is passed to `target_compile_definitions`. With Visual Studio, it goes into the `PreprocessorDefinitions` element of the `.vcxproj` file. Both forms below are given by the Windows build-errors guide of the Zoom plugin in Anthropic's knowledge-work-plugins repository.

```cmake
target_compile_definitions(YourTarget PRIVATE WIN32)
```

```xml
<PreprocessorDefinitions>WIN32;_DEBUG;_CONSOLE;%(PreprocessorDefinitions)</PreprocessorDefinitions>
```